**Fixing "skill or command name refused" in Claude Code**

The notice "skill or command name refused" is fixed by changing the name. Remove the disallowed characters (hidden, direction-changing or blank-like characters, `<` and `>`) by renaming the folder or file or by editing the `name:` line. Shorten any name that is over 256 characters. Restart the session afterward, unless the file sits in a directory Claude Code watches for changes. If the skill comes from a plugin you didn't write, ask the plugin's author to rename it.